**Our trust team has its own taxonomy of abuse labels. Can those go in the categories of a Safety Case response?**

They can't, unless a label is also a value that a Safety Case can hold. In Enterprise Frontier Safeguards (beta), each Safety Case that Anthropic sends lists the kind of risk that was found in its own `policy_categories` field. When your response file confirms a violation, choose its `policy_categories` from that list. If none of the listed values fits what you found, send `other`.

Suppose the Safety Case lists `["cyber"]`. You send `["cyber"]` when that describes the violation, and `["other"]` when it doesn't. The file is valid only if every category in it is a value that a Safety Case can hold, such as `cyber` or `other`, so map your internal labels before writing.